**Researching competitors with Anthropic's PM plugin**

When a product manager needs competitors researched and written up with feature comparisons, an analysis of positioning, and the strategic implications, the command to use in Anthropic's Product Management plugin is `/competitive-brief`. Win/loss analysis, feature comparison matrices, and positioning analysis are listed as the contents of the plugin's skill for this area, which is called `competitive-analysis`.